**Q: My understanding is that Vuetify MCP has version-specific lookups for components and directives, not just one generic docs search. Is that right?**

Yes. Vuetify MCP, the official hosted Model Context Protocol server for Vuetify, lists separate tools for components, directives and release notes whose names end in `_by_version`. Its documentation tools include:

```
get_component_api_by_version
get_directive_api_by_version
get_release_notes_by_version
get_exposed_exports
get_feature_guide
get_feature_guides
get_frequently_asked_questions
get_installation_guide
```

Note that `get_feature_guide` (singular) and `get_feature_guides` (plural) are two distinct tools. The server covers the component and directive APIs of Vuetify 3 and 4, and its public documentation tools require no account.